**Picking the right time from a Claude Academy enrollment**

Three questions about a Claude Academy enrollment map to three UTC fields in the Admin API. When did the member earn the course's badge? Read `badge_issued_at`, which is `null` if they don't have it. When did they first enroll, counting the date from Skilljar (the former course site) for enrollments that came from there? Read `created_at`. When was the enrollment recorded by Claude Academy, last changed in status or badge, or moved by the member to your organization, whichever happened last? Read `updated_at`.